**Q: If the Investigator's Brochure mentions a reaction as a known effect of the whole drug class, then it's expected for our drug too, right? We're using the protocol template from anthropics/healthcare.**

No. Under the definition in that template, part of the clinical-trial-protocol skill in Anthropic's anthropics/healthcare repository, a class-level mention is not enough. "Unexpected" also covers adverse events or suspected adverse reactions that the Investigator's Brochure, package insert or device labeling mentions as occurring with a class of drugs (or other medical products), or as anticipated from the study intervention's pharmacological properties or other characteristics, when they are not specifically mentioned as occurring with the particular study intervention under investigation.